Noor, an interior designer, has a floor plan in PDF form to send back to her builder. She wants to box the kitchen, ring a misplaced doorway, draw where a partition should run and leave a couple of written remarks.

The `/pdf-viewer:annotate` command, from the PDF Viewer plugin in Anthropic's GitHub repository anthropics/knowledge-work-plugins, has annotation types for both needs. It offers two kinds of comment: note, which is a sticky note, and freetext, which is visible on the page. It also offers three shapes: rectangle, circle and line. Noor can ask Claude for a rectangle around the kitchen, a circle on the doorway and a line for the partition. A remark that should be visible on the plan itself goes in as freetext, and a side comment can be a sticky note.